`account` is a subagent of the fictional Tamberwick Home system in the support-desk example of anthropics/single-agent-loop-kit, and the example's answer key marks it `fold`. It consists of a three-line prompt over three API calls. There is no procedure in it worth turning into a skill, so the key says it should become tools alone. The single rule it has, never print the full address, counts as a hard limit that belongs in the tool.